**Budget forecast help: we're switching to a Claude model with always-on thinking. Can I assume our output token volume stays the same?**

Don't assume that if the workload ran without thinking before. Moving such a workload to a Claude model whose thinking is always on can raise the number of output tokens billed, so measure it on sample requests instead of carrying the old figure forward. On those models, the effort parameter is the main control over thinking spend. Trying to switch thinking off is not a safe alternative, because some current Claude models answer a disabled or budgeted `thinking` configuration with a 400 error. Lower effort trades capability for cost, so check each level against your eval.